`capability_access_all_ga` is a blanket capability-access mode reported in the `action` field of an `organization` grant by `anthropic_beta_rbac_role_permissions`, a data source in the public beta Anthropic Terraform provider. It starts from the product-feature entitlements that `capability_access_all` grants and keeps the subset for stable features. That subset is taken as it stands at permission-check time. Like `capability_access_all`, this mode grants no model-access entitlements.